A `429` or `529` status on a Claude API call that set `speed: "fast"` can indicate that the call ran past a limit or past available capacity. These two codes are how fast mode, Claude's faster inference configuration, signals an exceeded rate limit, an exceeded ramp limit (a limit that applies after usage climbs sharply), or exhausted capacity. Error handling for fast mode requests should therefore cover both status codes.